With 25 pass-or-fail test cases, each run twice, a developer of a board-game rules helper on the Claude API sees a new prompt beat the old one by eight points. He wants a quick way to tell whether that is luck.

For a pass-rate metric, the eval's noise floor (the half-width of the paired-difference 95% confidence interval) is roughly `1/sqrt(n·R)`, where n is the number of cases and R is the number of reps. In Python:

```python
from math import sqrt

def noise_floor(n, R):
    return 1 / sqrt(n * R)

noise_floor(25, 2)   # about 0.14, or ±14 points
noise_floor(100, 2)  # about 0.07, or ±7 points
```

At 25 cases × 2 reps, his eight points sit inside the ±14-point noise. At 100 cases × 2 reps the floor falls to about ±7 points. The formula is an approximation, and it applies to pass rates.